The number at the top of a hill-climbing report is not necessarily the number being optimized. A loop tuning a Claude-powered app for latency on a fixed eval might still lead its report with a pass/fail score, because the headline goes to the first `binary`-kind item in the `metrics` list, falling back to `metrics[0]`. Choosing the winning round, `best`, follows a different input: the metric or perf field targeted, the direction to move it and the metrics that must hold. `_state.json` records those under `goal`.